Admins who want to see where their organization's Claude spend goes, and to control it, have four additions to work with. They can view usage and cost per group and per user, open Claude Code tabs covering value and usage, put questions to the analytics in everyday wording, and receive alerts as spending nears a limit. Anthropic announced these together as new analytics and cost controls for Claude Enterprise.